# Questions and Answers: Custom UI Calls in the Zoom Meeting SDK for Windows

These answers follow the Meeting SDK (Windows) skill in the Zoom plugin of the anthropics/knowledge-work-plugins repository.

**Which calls create and destroy an SDK-rendered UI, where the SDK draws the video?**
The pairs are `CreateCustomizedUIMgr()` with `DestroyCustomizedUIMgr()`, and `ICustomizedUIMgr::CreateVideoContainer()` with `DestroyVideoContainer()`. Elements come from `ICustomizedVideoContainer::CreateVideoElement()`.

**How are those elements driven?**
`IActiveVideoRenderElement` offers `Start()` and `Stop()`. `INormalVideoRenderElement` offers `Subscribe(userId)`. `IVideoRenderElement` provides `SetPos(RECT)`, `Show()` and `Hide()`.

**What are the calls for self-rendered video, where the app draws raw frames?**
A renderer for one participant comes from `createRenderer()`. Quality is set with `IZoomSDKRenderer::setRawDataResolution()`, and `IZoomSDKRenderer::subscribe(userId)` attaches the renderer to a participant. Frames arrive in `onRawDataFrameReceived(YUVRawDataI420*)` and status changes in `onRawDataStatusChanged(RawDataStatus)`, both on `IZoomSDKRendererDelegate`.

**Why might a subscribed renderer get no frames?**
One requirement to check is `IMeetingRecordingController::StartRawRecording()`, which must be called before raw frames flow.

**Must an application commit to one set of calls?**
No. A hybrid application initializes with `ENABLE_CUSTOMIZED_UI_FLAG`, builds its main view on an `ICustomizedVideoContainer`, and additionally calls `createRenderer()` and `subscribe()` for specific users. The SDK's rendering and the raw-frame capture can run at the same time.